**I assumed the email in a refreshed ID token stays frozen at whatever the user had when they signed in with Claude. And since `email_verified` is gone, it's unverified now, right?**

Both assumptions are mistaken. With signing in with Claude, which is in beta, a refresh whose scopes include `email` returns an ID token with the account's current email address, so the value can differ from the one you saw at sign-in.

ID tokens from a refresh never include `email_verified`, so its absence there doesn't show whether the address is verified. The rule that an absent `email_verified` means unverified applies to the ID token at sign-in. After a refresh, compare the address with the one you stored at sign-in to decide how to treat it.